A city-by-city weather report that outgrows its token limit can be requested again without leaving the PHP loop. With the Claude API's beta tool runner in the PHP SDK, the steps are to detect truncation, compare the current limit with a ceiling, and either stop or raise the limit. The example ceiling is 8192, and `min()` keeps the doubled value from passing it. Truncation shows up as `BetaStopReason::MAX_TOKENS->value`, imported from `Anthropic\Beta\Messages\BetaStopReason`. The new limit goes to `setMessagesParams()`, which throws away the partial message so that the retry uses more tokens.

```php
if ($message->stopReason === BetaStopReason::MAX_TOKENS->value) {
    $current = $runner->getParams()['maxTokens'];
    if ($current >= $maxTokenCeiling) {
        echo "Hit ceiling ({$maxTokenCeiling}), accepting truncated response.\n";
        break;
    }
    $doubled = min($current * 2, $maxTokenCeiling);
    $runner->setMessagesParams(['maxTokens' => $doubled]);
}
```